**Q: Desktop extension deletion event has `version: null`. Missing data?**

No, null has a meaning there. In the Compliance API activity feed (`GET /v1/compliance/activities`), `desktop_extension_deleted` records that a desktop extension was deleted, either globally by an admin or org-scoped by an org owner. Its optional `version` field names the specific version that was deleted, and it is null if all versions were deleted. The `extension_id` field holds the DXT extension ID.

These fields from such an activity describe a deletion of every version:

```json
{
  "type": "desktop_extension_deleted",
  "extension_id": "...",
  "version": null
}
```

A string in `version` would instead point to the single version that was removed.